**Why is Claude Code asking me before it writes to `.zshenv`? It's just a dotfile.**

Some dotfiles can cause commands to run, which is the reason for the prompt. Claude Code 2.1.160, released June 2, 2026, added a prompt before writing to the shell startup files `.zshenv`, `.zlogin` and `.bash_login`, and before writing to `~/.config/git/`. Writes to those locations could otherwise lead to unintended command execution. The prompt is a deliberate safeguard and not a malfunction, so read the proposed change and approve it only if it is something you wanted written there.